`/turf:destroy` is a command in the Turf plugin for Claude Code, a self-hosted infrastructure-as-code tool listed in the Claude marketplace. It uses Turf to tear down all infrastructure that a configuration directory manages. According to the listing, the command runs only when the user types it:

```
/turf:destroy
```